**Our team lives in Linear and Slack, plus an in-house SaaS app we log into. Do I need to install something in Claude Desktop for each of those?**

No, those call for remote connectors rather than desktop extensions. When a tool is a cloud or SaaS service that you sign into, Claude should reach it through the web with a remote connector. Slack, Notion, Linear and GitHub all fall into this group, and so does your company's own SaaS product. After you connect one, it is available on web, mobile, Cowork, Claude Desktop and Claude Code. Desktop extensions are meant for tools that run on your own machine.